`platformOverrides` is an object on a `managedMcpServers` entry in Claude Desktop on 3P, with three children: `win32` for Windows, `darwin` for macOS and `linux` for Linux. On that operating system, each setting given there replaces the entry's own, and a setting left out keeps the entry's value. Lists and maps are replaced, not merged. A mistake under any one operating system drops the MCP server on all of them.

```json
{
  "name": "tickets",
  "transport": "stdio",
  "command": "C:\\Tools\\tickets-mcp.exe",
  "platformOverrides": {
    "darwin": { "command": "/usr/local/bin/tickets-mcp" },
    "linux": { "command": "/opt/tickets/tickets-mcp" }
  }
}
```